Before her team writes any code for a Zoom chat integration, a project manager named Odile wants to confirm that the app setup is done.

The Zoom plugin's team-chat setup guide in anthropics/knowledge-work-plugins provides a checklist to verify before development. Every app needs:

- a General App (OAuth), not Server-to-Server
- an appropriate App Management Type (Admin-managed or User-managed)
- a configured OAuth redirect URL
- URLs added to the OAuth allow lists
- all required scopes, meaning the app's permissions
- all required credentials
- a `.env` file containing the credentials
- the app successfully added to the account

If the team is building a chatbot, two more items apply: Team Chat enabled in the **Surface** tab, and Team Chat Subscription configured. Without that subscription, the bot will not appear in Team Chat.